**`error_code` values for the advisor tool**

`error_code` names the reason that a consultation with the Claude API's advisor tool (beta) failed. It appears on an `advisor_tool_result_error` object, which takes the place of the advice as the `content` of the `advisor_tool_result` block. Seven values are possible: `max_uses_exceeded`, `prompt_too_long`, `too_many_requests`, `overloaded`, `unavailable`, `execution_time_exceeded` and `model_not_found`. A request that goes past the optional `max_uses` cap on consultations, for example, gets this `content`:

```json
{"type": "advisor_tool_result_error", "error_code": "max_uses_exceeded"}
```